An operations analyst has connected chat, email, cloud storage and a project tracker, and he wonders whether one question means four lookups queued one behind another. The notes in the search skill of Anthropic's enterprise-search plugin rule that out: "Always search multiple sources in parallel — never sequentially". Claude first breaks the question into a sub-query for each available source, written in that source's native search syntax. It then runs all the sub-queries simultaneously and does not wait for one source before searching another. The skill also tells Claude to note any source that fails or returns an error without letting that failure block the rest. For the analyst, all four connected tools are queried at the same time.